"Campaign Configured but Not Showing" is an entry in the Virtual Agent troubleshooting guide of the Zoom plugin for Claude. It covers a Zoom Virtual Agent campaign that has been set up yet does not appear, and it recommends two checks. The first applies when an Android or iOS WebView (a web view embedded in a mobile app) is in use: confirm that the campaign's targeting includes mobile. The second is to validate the network responses from the style/config API.